**What a clean failure list does and does not prove**

In Claude Managed Agents (beta, `managed-agents-2026-04-01`), every attempt by a scheduled deployment to start a session produces a deployment run record. There are two common ways to read these records, and one problem that neither reveals.

The full history comes from an unfiltered listing. This Python loop prints the session ID where the trigger worked and the error type where it did not:

```python
for run in client.beta.deployment_runs.list(deployment_id=deployment.id):
    print(run.created_at, run.session_id or run.error.type)
```

The narrower view uses the `has_error` filter to return failures alone. Python passes `has_error=True` to the same method, raw HTTP uses `GET /v1/deployment_runs?deployment_id=...&has_error=true`, and TypeScript iterates with `for await`:

```typescript
for await (const run of client.beta.deploymentRuns.list({
  deployment_id: deployment.id,
  has_error: true,
})) {
  console.log(run.created_at, run.error?.type, run.error?.message);
}
```

A run's `error` explains why session creation was rejected. An empty failure list therefore shows that no trigger attempt was turned away, and it says nothing about whether the agent finished its work.

Consider a session that was created and then reached a tool call needing approval. That happens under `always_ask`, the default for MCP tools, and under `auto` when no determination is made. A scheduled firing has no client attached, so nobody is present to respond and the wait has no end. The remedy is a handler for the `session.status_idled` webhook that answers the call. Deployments with async tools need one more step: the webhook might not fire for such a call, so the operator also lists the events of `running` sessions.